A site reliability engineer added a key check to a deployment script, and the script's HTTP client gives up after ten seconds. On some runs it aborts before any answer arrives, leaving her unsure whether the key or the script is at fault.

Her script calls Validate External Key, a beta organization endpoint of the Claude API at `POST /v1/organizations/external_keys/{external_key_id}/validate`. On each call, Anthropic performs an encrypt/decrypt roundtrip against the configured key in the customer's KMS (key management service) and waits up to 30 seconds for the result. A client that stops at ten seconds can therefore hang up while Anthropic is still waiting. She should raise the client's timeout above 30 seconds. The endpoint then reports the outcome itself: `status` is `success` if the roundtrip succeeded, and `failure`, with an error message, if it failed or timed out.